**Stopping reads beyond the working directories in auto mode**

Users of auto mode stopped seeing the one-time question that used to come before the first read outside the working directories, because Claude Code 2.1.339 removed it on December 7, 2026. Anyone who wants those outside reads prevented can no longer count on being asked. A setting still does the blocking, and its name is `permissions.blockReadsOutsideWorkingDirectories`.